A marketing operations lead is reviewing tools that make AI-drafted copy sound like her company, and she wants to see a finished rewrite before she trusts one. Brand Voice, a Tribe AI plugin for Claude Cowork, includes such samples. The plugin sits in the partner-built folder of the GitHub repository anthropics/knowledge-work-plugins, and its brand-voice-enforcement skill has a reference file at `partner-built/brand-voice/skills/brand-voice-enforcement/references/before-after-examples.md`.

For each content type, the file shows a generic version, a version with the brand voice enforced, and annotations explaining what changed and why. She can read a bland draft, compare it with the on-brand rewrite, and use the notes under "What Changed" to trace the edits to named voice attributes and tone settings. The company in the samples is a fictional B2B SaaS business.